# Glossary: names found in a Claude Tag `ccr_agent_updated` event

`ccr_agent_updated` is the Activity Feed event for a setting change on a Slack channel or Slack workspace, which event names call an *agent*. Its `updated_fields` list uses the feed's vocabulary. The Claude Tag API behind these settings is in beta for Claude Enterprise organizations.

**`default_environment_id`**: The `environment_id` setting changed.

**`default_model`**: The `model` setting changed.

**`guest_policy`**: The setting of the same name changed.

**`is_virtual`**: This name corresponds to no setting and appears beside the ones that changed. It says that, until your API request, the channel or workspace had no stored setting and no attached Bundle. Two things are ignored in that test. One is the starting model of a code channel, meaning a channel started from another channel. The other is a reply mode that a person chose in Slack, even if a read of the settings returns it.

**`self_sleep`** and **`wake_level`**: The `reply_mode` setting changed. They always appear together for such a change.

**`slackbot_version`**: The `enabled` setting changed. Despite its wording, this is the feed's label for that setting.

**`system_prompt_addendum`**: The channel's or workspace's `instructions` setting changed. The same name has a second home in `ccr_agent_proxy_profile_updated`, where it means that a Bundle's instructions were edited. That Bundle event leaves out the instruction text. Check which event you are reading before deciding whose instructions changed.